A nonprofit's lone analyst, Mei, keeps donor records in a Supabase database and asks for a query without saying which database she uses. When the SQL dialect is not already known, the `/write-query` skill of Anthropic's Data Analyst plugin tells Claude to ask. The choices it offers are PostgreSQL (including Aurora, RDS, Supabase and Neon), Snowflake, BigQuery from Google Cloud, Redshift from Amazon, Databricks SQL, MySQL (including Aurora MySQL and PlanetScale), SQL Server from Microsoft, DuckDB, SQLite, or Other, in which case Claude asks for specifics. Mei's Supabase database falls under PostgreSQL. The skill also tells Claude to remember the dialect for future queries in the same session, so the follow-up requests she makes in that session should not need the answer repeated.